After installing Zoom's prebuilt video interface package in a React project for a virtual events agency, Aisha hits errors before she has written much code of her own. She suspects her setup but can't say which part.

Her first check should be versions. The UI Toolkit runbook in the partner-built Zoom plugin from anthropics/knowledge-work-plugins advises validating the installed package's peer dependencies, which are the libraries a package expects the host project to supply. It gives the reason directly: a React version mismatch is common with the Zoom UI Toolkit. Aisha should look at the peer dependencies declared by the toolkit version she installed and compare the React version there with the one her project uses. The advice sits under the runbook's step 3, Confirm Framework Constraints.